**Mixing up two apps' service accounts**

An organization running two apps on Linked billing (Claude Platform OAuth, in beta and subject to change) might authenticate as the first app's operator service account while putting the second app's client ID in `oauth_app_id`. Unless that account is also the second app's operator service account, neither a status check nor a call to the unlink endpoint succeeds, because only the operator service account of the named app is allowed. A token of the matching account fails too if it's limited to one session. In both cases the response status is `403`.